Tomás builds mobile apps and has never called a language model from code. His company uses Google Cloud, and he needs to get from nothing to a working chat that remembers earlier messages, shows text as it arrives and returns output his app can parse.

His starting point is "Accessing Claude with the API", the first module of the Claude Academy course "Claude on Google Cloud", which uses Claude Haiku 4.5. It opens with lessons on accessing the API, Vertex AI setup and making a request. Multi-turn conversations, system prompts and temperature come next. The last lessons are response streaming, controlling model output and structured data. For Tomás, multi-turn conversations addresses the chat history, response streaming the incremental display, and structured data the parseable output. A quiz closes the module.